**Q: What happens to a Claude Code background session once its scheduled task no longer exists? And how do I stop all my background agents at once?**

Since Claude Code 2.1.290, a background session whose scheduled task is gone moves to Completed about 20 seconds later. It can also be updated or shut down when it is idle.

To stop all background agents, use the Ctrl+X Ctrl+K shortcut. Version 2.1.290 made it easier to find by improving the permission prompts that come from background agents, which show the Ctrl+X Ctrl+K shortcut. When a background agent asks you for permission, the keys that stop every background agent are displayed in that prompt.